**I'm writing error handling around one-turn system messages. Which errors tell me I've put something unsupported in one?**

Three validation errors cover unsupported content on a turn-scoped system message, which is a `role: "system"` message with `clear_at: "next_user_message"` (Claude Messages API beta, header `mid-conversation-system-clear-at-2026-08-21`):

```text
messages.3: a turn-scoped system message supports text blocks only (clear_at: 'next_user_message')
messages.3: output_config is not permitted on a turn-scoped system message (clear_at: 'next_user_message')
messages.3.content.0: cache_control is not permitted on a turn-scoped system message (clear_at: 'next_user_message')
```

All three end with the same parenthetical. For the first two, move `tool_addition` blocks, `tool_removal` blocks or `output_config` to a separate system message without `clear_at`. For the third, relocate the cache breakpoint to the last block of the preceding user turn.